**A Windows administrator who keeps getting Bash**

Luis automates Windows servers and writes everything in PowerShell. He had enabled the PowerShell tool in Claude Code, yet Claude kept reaching for Bash, and his copy of PowerShell 7 from the Microsoft Store went unnoticed. He got used to repeating "use PowerShell" in every prompt.

Claude Code 2.1.126 (May 1, 2026) changed both behaviors on Windows. With the PowerShell tool enabled, Claude began treating PowerShell as the primary shell instead of defaulting to Bash. The release also started detecting PowerShell 7 installed in three ways: through the Microsoft Store, from an MSI without PATH, or as a .NET global tool.

Luis needs version 2.1.126 or later, which `claude --version` confirms, and he must keep the PowerShell tool enabled, because the primary-shell change was tied to that condition.